For Claude to read a marketplace project in GitLab, along with plugin source projects on that same host, it needs a credential whose user holds at least the Reporter role on each of them. With a fine-grained personal access token, grant Project: Read, Branch: Read, and Repository: Read. With a legacy scoped token, `read_api` is the minimum scope. Personal, group, and project tokens are all accepted. This credential is the GitLab access token required by the beta GitLab sync for organization plugin marketplaces on Team and Enterprise plans.